The `join_url` returned by the Zoom REST API is a browser link. The Zoom plugin's REST API runbook, in Anthropic's knowledge-work-plugins repository, warns that it is not a Meeting SDK join payload and lists the confusion among its common integration mixups. The runbook explains the boundary: the REST API creates and manages Zoom resources, whereas the Meeting SDK and the Video SDK are separate integration surfaces.